**Three questions before sending a sampling value to Claude**

To avoid a 400 error from a sampling field, a developer asks which Claude API version the request uses, which model it names, and whether thinking is on. The second and third questions matter only on `2023-06-01`, where they determine the permitted values. The first can end the check early: one version allows no `temperature`, no `top_p` and no `top_k` for any model, and that version is `2026-10-21`.